Lindiwe is converting a cover-letter generator so that output flows to the browser while Claude writes. She swapped the method name in her Go handler, kept `, err :=` on the left side, and the build broke.

The streaming method of the Anthropic Go SDK, `client.Messages.NewStreaming`, takes the same inputs as `client.Messages.New`: a context and an `anthropic.MessageNewParams`. What it returns is different, namely a stream alone with no second `err` value. `stream.Next()` moves to the next event, `stream.Current()` reads it, and failures surface through `stream.Err()` after the loop finishes.

```go
stream := client.Messages.NewStreaming(context.TODO(), anthropic.MessageNewParams{
	Model:     anthropic.ModelClaudeOpus5_6,
	MaxTokens: 1024,
	Messages:  messages,
})

for stream.Next() {
	event := stream.Current()
	_ = event // handle each event here
}

if stream.Err() != nil {
	panic(stream.Err())
}
```

Her error handling moves from the line that starts the request to the check below the loop.